A five-column table plus a brief rationale for the top 5 priorities is the output that Anthropic's create-cowork-plugin skill prescribes for its sample ticket triage agent. In order, the columns are Ticket, Type, Effort, Dependencies and Priority, and the rationale comes after the table. Claude receives this requirement under "Output Format" in `agents/ticket-analyzer.md`, the file defining the `ticket-analyzer` agent of the `engineering-workflow` example plugin in the knowledge-work-plugins repository.